**The `--restricted` flag and `bypassPermissions` in Claude Code**

`--restricted` is a Claude Code launch flag that requires v2.1.248 or later. A session started with it refuses `bypassPermissions`, the permission mode that disables most permission prompts and safety checks. Combining the two produces this error:

```text
Error: bypassPermissions not supported in restricted mode
```

There are two fixes. To stay in restricted mode, remove whichever flag or setting enables `bypassPermissions`, such as `--dangerously-skip-permissions`. To keep `bypassPermissions`, start without `--restricted` or `CLAUDE_CODE_RESTRICTED`. Bypass mode belongs only in isolated environments like containers, VMs, or dev containers without internet access.